**Q: Which REST calls manage tables in BigQuery? I want the short list.**

The endpoint reference in the bigquery-api skill, part of the bigquery plugin in Anthropic's `anthropics/claude-tag-plugins` repository, splits them across two paths, where `{p}` is the project, `{d}` the dataset and `{t}` the table.

On the collection path `/projects/{p}/datasets/{d}/tables`, `GET` lists tables as lightweight summaries and accepts `maxResults` and `pageToken`, while `POST` creates a table.

On the single-table path `/projects/{p}/datasets/{d}/tables/{t}`, `GET` returns full metadata, `PATCH` applies a partial update, `PUT` performs a full replace and `DELETE` removes the table.

All of these paths sit under the root `https://bigquery.googleapis.com/bigquery/v2`.